**Choosing between the Compliance API and OpenTelemetry logging for Cowork and Claude Code sessions**

A Claude Enterprise organization can see what happens in Cowork and Claude Code sessions through the Compliance API session endpoints or through OpenTelemetry logging. Anthropic recommends the Compliance API for retrieving session content. The API has two families: local sessions, which run on users' machines, and remote sessions, which run in the cloud.

*Who moves and stores the data?* Both Compliance API families use a pull model. You query and export over HTTPS, Anthropic hosts the infrastructure, and your existing Compliance Access Key works. OpenTelemetry uses a push model and streams data to your OTLP collector. An admin has to configure an OTLP endpoint and content-capture settings, and you operate the collector and the storage.

*Do you need the substance of tool calls?* Choose the Compliance API. Its transcripts keep 10,000 bytes of each tool input and of each tool result text entry by default, and up to about 1 MiB on request. File contents come through the tool calls as text only. Non-text content becomes a placeholder in a local transcript and is left out of a remote one. OpenTelemetry records user prompts and assistant responses, subject to content-capture settings, but for tools it provides truncated input summaries, result metadata such as size and success, and file paths. Claude Code adds an optional, size-capped setting that also captures tool result content and file contents.

*Do you need terminal type or workspace paths?* Choose OpenTelemetry. Neither session family returns host and device metadata.

*Do you need token usage and cost?* The session endpoints do not report them. OpenTelemetry does, and so does the Claude Enterprise Analytics API.